A query that ignores a dimension is the suspected cause when values repeat identically across time periods or segments. Incomplete data may lie behind a rate of exactly 0% or 100%, and a filter or default value issue is suggested by a count or sum that lands on an exact round number. Because reality is usually messier, a result that perfectly confirms the hypothesis should also be investigated. Anthropic's Data Analyst plugin gives these explanations for the red flags in its `/validate-data` skill.